About 5 minutes of idleness is enough to end a Kubernetes sandbox, along with any processes that an agent left running there, in self-hosted Claude Managed Agents releases after 0.15.0. Earlier releases defaulted to 30 minutes. To get that longer period back after an upgrade, edit all of your sandbox values files, not only one, and give `30m` to the setting `sandbox.idleTimeout`.